**Starting Claude apps gateway in private subnets on ECS**

Before Claude apps gateway runs, its ECS task must reach AWS Secrets Manager for its secrets and Amazon ECR for its image, and at that stage the `awslogs` driver must reach CloudWatch Logs. Private subnets that can't reach Secrets Manager or ECR cause a `ResourceInitializationError`, with no gateway log output. A network with no NAT can supply the paths through three kinds of interface endpoint (Secrets Manager, ECR, CloudWatch Logs) together with a gateway endpoint for S3. The other way to provide this egress is a NAT gateway.